**What's the outline of AI Fluency for Scientists?**

*Just the section list, please. I want to see the order before I commit.*

The Claude Academy course AI Fluency for Scientists (beta) is divided into six sections, in this order:

1. Lay the groundwork
2. Give AI the context and goals it needs
3. Build good habits for working with AI
4. Learn to work agentically
5. Find the edge of Claude's evolving capabilities
6. Set benchmarks for the progress that matters to you

The sequence opens with planning how you will collaborate with an AI and closes with building your own benchmark, a standard test that tells you whether a new model is better at your work.